**Q: I enabled `web_search` and my Claude API response has `server_tool_use` blocks in it. Am I meant to act on those, or has the search already happened?**

In the common case, it has already happened. `web_search` is a server tool, one whose code Anthropic runs. When a turn calls only server tools, a loop on the server performs the operation and feeds the output to the model before the response reaches you.

The `server_tool_use` blocks show what ran and what came back. Your application's job is to enable the tool and read the final answer, without taking part in the execution loop. The main exceptions are a server-side loop that pauses before finishing (`pause_turn`) and a turn that also calls a client tool, meaning one that your application runs.